The second and later turns of a message thread (beta) on the Claude Messages API go out without a system prompt and without tool definitions. Including either one on such a continue request, even with the value `null`, produces a 400. Cache breakpoints set on the prompt or the tools stay behind too. The place for `system`, `tools` and the `cache_control` on them is the create request that opened the thread. A valid follow-up turn looks like this:

```json
{
  "model": "claude-opus-5-6",
  "max_tokens": 16000,
  "messages": [{"role": "user", "content": "How long does standard shipping take?"}],
  "thread": {"type": "continue", "previous_message_id": "<previous response id>"}
}
```